# One bucket, two settings: Transcript storage in Enterprise Frontier Safeguards

Enterprise Frontier Safeguards (EFS) is in beta. Its customer-owned storage keeps a workspace's Sealed Safety Data in a bucket in your own cloud account, and that bucket can also receive the workspace's Transcripts and Safety Cases. The two travel as a pair: they land in the same bucket, and neither can be selected alone. The work has two stages, confirming that the bucket can receive them and then selecting it for the workspace.

On Claude Platform with Amazon S3, the first stage is a matter of reading the names of the bucket's roles. A bucket whose role names begin with `anthropic-efs-<RoleDigest>-` qualifies. A bucket whose roles have fixed names, for example `anthropic-efs-ingest`, does not, and the remedy is to change to a new bucket and select it under both storage settings.

The second stage happens on the workspace's Data retention page in the Claude Console. The two settings are **Safety Case and Transcript storage** and **Sealed Safety Data storage**, and both should name one bucket. A different bucket under the first setting might never receive the files, even when the save goes through. If **Safety Case and Transcript storage** is absent while the **Enterprise Frontier Safeguards** card is selected, contact your Anthropic account team.

Saving triggers a check. Anthropic verifies that the bucket is set up for Transcripts and Safety Cases, and a refusal stops the entire save, not only that one setting.

Claude Platform on AWS and Claude Models on Google Cloud (Anthropic managed) have their own EFS setup steps for this setting.